A dental practice administrator has a few minutes between patients and expects a long questionnaire before any hiring documents get written. The worked example for the job-post-builder skill in Anthropic's Small Business plugin shows a much shorter exchange. After extracting the hiring details from a request that covers the role, pay, location and interview rounds, Claude confirms them and asks exactly one question before starting.

In the made-up Senior Product Manager example, Claude says: "Got it — hiring packet for a Senior PM on the payments team, USD 160–185k, remote-friendly NYC. One question before I start: do you have an existing job description or offer letter template I should use as the starting point, or should I build from scratch?" The administrator can prepare by checking whether the practice already has either document on file.